**`tool_runner`, `toolRunner`, `ToolRunner` and `NewToolRunner` on a thread**

Called on a thread object, these methods run the Claude SDK's beta tool runner on that existing message thread. Message threads are themselves a beta (header `message-threads-2026-08-12`) that keeps a conversation on the server. The C# and Go forms take the tools as an argument.

| SDK | Call |
| --- | --- |
| Python | `thread.tool_runner()` |
| TypeScript, Java | `thread.toolRunner()` |
| C# | `thread.ToolRunner(tools)` |
| Go | `thread.NewToolRunner(tools)` |
| PHP | `$thread->toolRunner()` |
| Ruby | `thread.tool_runner` |